**Q: I thought prompt caching was something I had to opt into when using Claude Code through Google Cloud. How do I enable it, and can it last longer?**

There's nothing to enable. Claude Code on Google Cloud's Agent Platform (formerly Vertex AI) turns prompt caching on automatically, with a default TTL (time to live) of 5 minutes. Two environment variables change that behavior:

```bash
# Request a 1-hour TTL
export ENABLE_PROMPT_CACHING_1H=1

# Or disable caching
export DISABLE_PROMPT_CACHING=1
```

The longer TTL has a cost: cache writes with a 1-hour TTL are billed at a higher rate. It's also possible to choose the TTL yourself, with one value for your main conversation and another for the requests Claude Code makes outside it.